A consumer electronics maker uses Slack Enterprise Grid and has just restricted Claude to approved channels. Three tickets reach the internal tools developer. Claude no longer answers in a four-person direct message, it went quiet in an approved channel shared across the Grid, and it still replies to an engineer in a one-to-one direct message.

All three match the scope of the steps that turn Claude Tag (Claude in Slack) off by default. Those steps also turn Claude off in group direct messages. They might turn it off in an approved channel that's shared across an Enterprise Grid. One-to-one direct messages fall outside them.

To limit one-to-one messages or a Grid's shared channels, follow [Limit Claude Tag to specific channels](https://claude.com/docs/claude-tag/admins/restrict-access#limit-claude-tag-to-specific-channels). The Claude Tag API used in the lockdown is in beta and limited to Claude Enterprise organizations.